A large-firm lawyer has two matters that involve the same agency rule. He asks two things about the tool that manages them: whether it will look into one matter while he works on the other, and whether it will alter files without telling him.

The matter-workspace skill in the regulatory-legal plugin of Anthropic's claude-for-legal repository sets a rule for each question. First, it instructs Claude not to read across matters unless `Cross-matter context` is `on` in the practice-level CLAUDE.md, the plugin's practice profile. The skill exists to keep one matter's context from leaking into another, and that setting is the stated exception.

Second, the skill instructs Claude to show the user what changed and to confirm before writing. The lawyer can check the `Cross-matter context` value in the practice-level CLAUDE.md to see whether reading across matters is permitted.